`user_profile_id` travels without a project ID when a platform on Amazon Bedrock calls Claude for an end customer who doesn't use Enterprise Frontier Safeguards (EFS). With the Anthropic Python SDK, the call omits the `X-Amzn-Bedrock-ProjectIdentifier` header that an EFS request carries:

```python
from anthropic import AnthropicBedrock

client = AnthropicBedrock(aws_region="us-east-1")

message = client.messages.create(
    model="us.anthropic.claude-fable-5-2",
    max_tokens=128,
    messages=[{"role": "user", "content": "Hello"}],
    user_profile_id="uprof_011CZkZCu8hGbp5mYRQgUmz9",
)

print(message.content)
```

Because this is a Claude Fable model, the account's retention mode must be `aws_review` in that Region. If the request is retained, Amazon stores and reviews it.